Printing the CA fingerprint is the step that comes before any request to revoke a certificate authority (CA) for an MCP tunnel in Claude Enterprise. Do it for each install of the tunnel stack, and only then ask an Owner, meaning someone with the Owner or Primary Owner role, to revoke. Each fingerprint identifies the CA that its install uses among those under **Certificates** on the tunnel's page. Before release 3.0.0, request the fingerprint from your Anthropic account team.